Managing the CLI subprocess and parsing messages are both treated as internal implementation details in the Claude Agent SDK for Python. The subprocess management code is in `transport/subprocess_cli.py`, while the logic for parsing messages is in `message_parser.py`. Both paths are relative to the folder that the anthropics/claude-agent-sdk-python repository uses for its internals, `src/claude_agent_sdk/_internal/`.